# Review: third-party access in an MCP server proposal

**Context.** The proposal describes a Model Context Protocol (MCP) server, targeting specification 2026-07-28, with tools that call a third-party service. It uses URL mode elicitation, in which the server sends the user to an external URL outside the client (a mode introduced in `2025-11-25` and subject to change).

```text
1. Forward the MCP client's bearer token to the third-party service.
2. If that fails, start a URL mode elicitation for third-party OAuth.
3. Return the third-party token to the MCP client, which resends it on each call.
4. Treat a finished third-party login as the user's login to our server.
```

**Step 1: remove.** Using the client's credentials against a third-party service is token passthrough, and MCP forbids it. The user MUST authorize the MCP server directly, in an interaction that happens outside the MCP protocol and leaves the client out.

**Step 2: keep, as the main path.** URL mode elicitation is what lets the server act as an OAuth client to a third-party resource server.

**Step 3: remove.** Third-party credentials MUST NOT transit through the MCP client, and the server MUST NOT transmit them to it. They are separate from the credentials the client holds for the MCP server, and the client must never see them. This step appears intended to keep the server stateless, which is not possible here: storing and managing tokens obtained through URL mode elicitation is the server's job, so the server must be stateful.

**Step 4: remove.** External authorization is separate from MCP authorization, the OAuth flow between client and server. A server MUST NOT rely on URL mode elicitation to authorize users for itself.

**Verdict.** Changes requested.